Deeper, more specialized coverage is the aim of the roadmap at the cybersecurity company Kai. The plan extends autonomous defense past Continuous Threat Exposure Management (CTEM), the cycle in which exposures are identified, prioritized, validated and remediated. The domains it targets are those where intelligence that Kai has already built offers a direct path to that coverage. This description was given by Kai's CEO and co-founder, Galina Antova, in Anthropic's case study on the company's use of Claude.